A stream handler that waits for incremental pieces of the advisor model's guidance will never receive them. With the Claude API's advisor tool (beta), the finished advice lands complete inside a single `content_block_start` event once the advisor call ends, and the executor model then goes back to streaming its own output. The advisor's token counts come in the `message_delta` event that follows, as an updated `usage.iterations` array. The block to read from that start event is the `advisor_tool_result`.